**Where does the structured result live on a Ruby response?**

*Learning as I go. I gave Claude a raw JSON schema through the Ruby SDK's `output_config`, and I expected a ready-made hash to come back. All I can see is `content`.*

The data is inside `content`, as JSON text. A response holds a list of content blocks, and with structured outputs the schema-shaped reply is the text of the block whose type is `:text`. Find that block, then parse it yourself:

```ruby
text = response.content.find { it.type == :text }.text
contact = JSON.parse(text)
p contact
```

For a contact schema, the printed hash looks like this:

```text
{"name" => "John Smith", "email" => "john@example.com", "plan_interest" => "Enterprise", "demo_requested" => true}
```

The keys are strings, so read a field as `contact["demo_requested"]`.